The `stop_reason` field on a background compaction response (Claude API, beta `compact-2026-09-04`) splits handling into two branches. Background compaction requests a summary while the conversation keeps adding turns. If the value is `"compaction"`, remove exactly the messages that the request held, insert the returned message where they were, and leave all later turns after it. Any other value means Claude produced no summary. The request then counts as failed, and the application keeps its full history.